When a company under coverage reports earnings, three jobs follow: reading the call transcript and filings, updating the coverage model, and drafting the post-earnings note. One component of the Claude marketplace's Earnings Reviewer plugin is described as handling all three, taking the earnings event from start to finish. That component is called earnings-reviewer, and its listing gives the trigger as "Use when a covered name reports."